**`Agent` tool result says `"remote_launched"`. How do I find the task?**

Use `sessionUrl`, which links to the cloud session that Claude Code dispatched the task to. In the Python Agent SDK, the value in `UserMessage.tool_use_result` has this shape:

```python
{
    "status": "remote_launched",
    "taskId": str,
    "sessionUrl": str,
    "description": str,
    "prompt": str,
    "outputFile": str,
}
```

`taskId` is the ID of the dispatched task, `description` is the task description, and `prompt` is what the agent runs. `outputFile` gives the file path that the agent's output gets written to. This variant has no `agentId`, unlike the `"completed"` and `"async_launched"` outputs, so branch on `status` before reading other keys.